Priya leads a small web team and wants to package her team's coding rules for Claude Code. Her draft mixes short universal rules with long per-language detail, and she isn't sure how to split it across files.

The plugin-structure skill of the plugin-dev plugin, in the GitHub repository anthropics/claude-plugins-official, includes a standard plugin example that shows one arrangement. The example is a made-up plugin called `code-quality`, and its `code-standards` skill uses two files:

```
skills/
└── code-standards/
    ├── SKILL.md
    └── references/
        └── style-guide.md
```

`SKILL.md` holds the core rules on formatting, naming, documentation, error handling and security. It ends with a "Detailed Guidelines" heading that points to `references/style-guide.md` for comprehensive style guides by language. Priya can keep her universal rules in the main file and move the JavaScript and Python specifics into the reference file.